**Rebuilding a server-side conversation from local history**

An agent whose conversation the Claude API can no longer extend gets going again from the history it kept locally. Two things come out of that history before it is resent: prompt-caching markers (`cache_control` breakpoints) on earlier messages, and any response whose stop reason was `schema_enforcement_failed`. The rest goes up in full, together with `system` and `tools`, in a request carrying `"thread": {"type": "create"}`. The response has a fresh `id`, which the next turn passes as `previous_message_id`. This sequence is the fix for `thread_not_found`, the 404 code of the message threads beta (header `message-threads-2026-08-12`).